**Q: I'm new to Tribe AI's Brand Voice plugin for Claude Cowork. Will the guidelines it generates show my team sample copy, or only describe the voice?**

They are designed to include sample copy. The plugin's guideline template, the structure that generated brand voice guidelines follow, has a "Content Examples" part divided in two. "Excellent Examples" contains full examples, each annotated with what makes it on-brand. "Examples to Avoid" contains full examples annotated with what is off-brand and how to fix it. One rule covers both kinds: the template's usage notes state, "All examples must have source attribution," so every example has to say where it came from.